The `bedrock` Cargo feature of the Anthropic Rust SDK (in beta) enables two Amazon Bedrock clients. The `bedrock_mantle` module serves `bedrock-mantle`, and the `bedrock` module serves `bedrock-runtime`. Claude Platform on AWS is not part of this feature: it has its own `aws` feature and `aws` module. All three modules are imported from `anthropic::platforms`.

```rust
use anthropic::platforms::bedrock_mantle; // feature: bedrock
use anthropic::platforms::bedrock;        // feature: bedrock
use anthropic::platforms::aws;            // feature: aws
```